**Retries in the `anthropic` Rust crate**

The `anthropic` crate, the official Rust SDK for the Claude API (in beta), retries failed requests itself. Retrying is built into the SDK, so a call such as `client.messages().create(&params).await` gets it without a loop written by the developer. Application code still has to deal with the errors that come back, which it does by matching on the `anthropic::CallError` variant and, for API errors, on `kind()`.